**I ran `unset ANTHROPIC_API_KEY`, but Claude Code is back to saying my key belongs to a disabled organization. Where else could that key be hiding?**

Start with the places that set the variable for your shell. On macOS or Linux, search `~/.zshrc`, `~/.bashrc`, and `~/.profile` for lines of this form and delete them:

```bash
export ANTHROPIC_API_KEY=...
```

On Windows, check your PowerShell profile at `$PROFILE` and your User environment variables. If the same message appears again after you unset the variable, two more places can supply the key: any `.env` file you load, and the `env` block in your Claude Code settings files. Remove `ANTHROPIC_API_KEY` from those as well, then run `/status` inside Claude Code to confirm the active authentication method.